**Q: I assumed I have to poll until a Claude Managed Agents session is idle before calling `events.send()`. True?**

That isn't required. You can enqueue events with `client.beta.sessions.events.send()` at any time, with no particular session status to wait for. There are two exceptions:

1. A call is waiting on your client, shown as `stop_reason: requires_action`.
2. The session has paused at its budget, shown as `budget_reached`.

In those states the session takes only settle events, such as a tool result or tool confirmation, and a `user.message` gets a 400. One softening applies: with async tools, a session that is waiting on you usually accepts the message. Outside these cases, send whenever you like and the server queues user events in order.